**A shared env file overrides federation**

A bike-share support bot loads one shared environment file for everything: its SDK worker, its CLI scripts and a few cURL checks. The federation settings look right, yet the worker isn't using them.

The file is the likely cause. In Linked billing, a beta on the Claude API that bills a customer's organization, SDK and CLI code authenticates through federation as the operator service account, the developer's own back-end identity. `ANTHROPIC_API_KEY` takes priority over federation, and `ANTHROPIC_AUTH_TOKEN` does too, so either one left set wins. Clear both where the worker and the CLI run:

```bash
unset ANTHROPIC_API_KEY
unset ANTHROPIC_AUTH_TOKEN
```

The cURL requests to the Claude API still need the service account's access token in `ANTHROPIC_AUTH_TOKEN`. Set it only in the environment where those cURL commands run.